A university department connected Claude to its mail and files early on. Lecturers can still search and read, but nobody can get Claude to create a meeting or post in a Teams channel. Dale, the tenant administrator, has changed nothing since the original approval.

The early approval is the likely reason. A Microsoft Entra tenant that approved the remote Microsoft 365 connector for Claude Desktop on 3P before Anthropic added the write scopes stays read-only until those scopes are approved. Write scopes are the Microsoft Graph permissions that let Claude act rather than only read, and there are eight:

- `Mail.Send`
- `Mail.ReadWrite`
- `MailboxSettings.ReadWrite`
- `Calendars.ReadWrite`
- `Files.ReadWrite.All`
- `ChatMessage.Send`
- `ChannelMessage.Send`
- `Chat.Create`

Dale can see which ones his tenant has approved on the **Permissions** page of the **M365 MCP Server for Claude** app, under **Enterprise applications** in the Entra admin center.